Claude for Outlook can connect through a third-party platform instead of directly to Anthropic. The prompt then goes only to the inference endpoint that was configured, such as Amazon Bedrock, Vertex AI, Microsoft Foundry, or an LLM gateway. With Amazon Bedrock, Vertex AI, or a gateway that routes to them, no mailbox content reaches Anthropic. Microsoft Foundry is different: there, Anthropic operates the Claude models and processes prompts as an independent processor for Microsoft.